**Q: I'm feeding image data to Claude Code through a pipe instead of a file. Does the image size limit still apply? I'm getting "Cannot read this as an image."**

The limit still applies. Claude Code's Read tool loads no more than 128 MB as an image. When the path is a pipe or a device rather than a regular file, Read stops once more than 128 MB has arrived and returns:

```text
Cannot read this as an image: <path> is a pipe or a device, not a regular file, and it sent more than 128MB without ending.
```

Point Claude at a regular image file instead. Keep that file under 128 MB, since an oversized regular file fails with a different error, `File is too large to read as an image (the limit is 128MB)`.